`/rate-limit-options` in Claude Code lets you pick a wait for a claude.ai usage limit reset yourself, and a wait picked there survives two events that end an automatic one. If the automatic continue setting (**Continue automatically at usage limit**) turns off, or the reset time moves past 24 hours, Claude Code ends only a wait that it started on its own. The wait you selected from the menu keeps counting down. Waiting for a reset requires Claude Code v2.1.234 or later.